A finance manager at a regional logistics firm needs to look after the company's Claude subscription costs. The IT lead hesitates, because the manager's job concerns invoices, and making her an Owner of the whole Claude organization would hand over far more than that job requires.

On Claude Enterprise plans, the IT lead does not have to make that trade. Custom roles on Enterprise plans include admin permissions for specific administrative areas, such as billing or privacy. A member can be given access to one of those areas without being made an Owner.

To set this up, the IT lead opens Organization settings > Roles and edits a custom role so that its admin permissions cover billing. The finance manager then gets her billing access through that custom role, and the list of Owners stays the same size.